**Onboarding memo: how we define tools for our Managed Agents agents**

Welcome. Before you send your first request to Claude Managed Agents (beta, `anthropic-beta: managed-agents-2026-04-01`), here is the order in which things happen and where each decision lives.

The agent comes first. You create it with `POST https://api.anthropic.com/v1/agents`, and only then can a session, meaning a run of that agent, refer to it. The agent's `tools` array is where built-in tools are granted or withheld, through an entry whose `type` is `agent_toolset_20260401`. When one run needs a different tool list, the session can use the `agent_with_overrides` form of its `agent` field. That override covers the one session and no others.

Web access is off unless the job calls for it. Put both of these items in the entry's `configs` array:

```json
{ "name": "web_fetch", "enabled": false }
{ "name": "web_search", "enabled": false }
```

Change `enabled` to true only when the job description itself requires the web. A request such as "build a general assistant" does not qualify, because general-purpose and open-ended jobs keep both tools off. In that case, tell the person who asked how to switch them on.

Approvals are governed by the permission policy. Writing `"permission_policy": { "type": "auto" }` inside the entry's `default_config` selects the `auto` policy, and from then on a tool call may stop and wait for approval. Two rules follow for any code you write to answer those pauses. An unwatched run gets `deny`. No handler may answer `allow` to every paused call.